**Q: When I wrap the Zoom SDK for a Windows .NET app, what belongs in the C# part, and how does the native SDK get loaded?**

In the Windows architecture laid out by the Zoom plugin's SDK wrappers guide (from Anthropic's knowledge-work-plugins repository), the C# application layer holds the UI controls and the business logic. It works with Zoom through the managed `ZOOM_SDK_DOTNET_WRAP` namespace, and a C++/CLI wrapper DLL, `zoom_sdk_dotnet_wrap.dll`, stands between that layer and the native code. The native Zoom SDK itself, `videosdk.dll` or `sdk.dll`, is loaded dynamically via `sdk_dll_path`. So a WPF or WinForms window handles the interface and application logic, while the native library is brought in dynamically from that path.